**Questions and Answers: Safety and Trust in ClassDojo's Use of Claude**

**How much did safety weigh in ClassDojo's choice of model?**
Safety was one of three factors, alongside tone and accuracy, that led the education company ClassDojo to pick Claude after it evaluated multiple AI models. Brendan Kereiakes, ClassDojo's Product Lead for Core, Growth & Teacher AI, said safety considerations were paramount because ClassDojo has a responsibility to protect children's data and maintain trust.

**What did ClassDojo observe about Claude's behavior?**
In Anthropic's case study, which names no specific model version, Kereiakes said, "Claude handles inappropriate prompts gracefully, maintaining context better, and staying within age-appropriate guardrails without constant supervision."

**Does ClassDojo use Claude for a security task directly?**
Yes. Claude powers ClassDojo's safety and identity verification, which takes the form of conversational flows. Their purpose is to ensure that only authorized users can access school spaces. The case study describes the flows as improving security while creating a more natural user experience.

**Where did ClassDojo's trust with users come from?**
It came from the way the company grew. Tom Pryor, Head of Product, said, "Unlike most education companies, we started small—one teacher and classroom at a time." Instead of going top-down to school districts, ClassDojo built a simple communication app that teachers, kids and families could start using right away. According to Anthropic's case study, this grassroots growth gave ClassDojo a deep understanding of classroom needs and built trust with millions of users, and the case study calls that foundation essential for introducing AI responsibly.